**I'm porting a Python handler to Go, and a colleague is doing Java. What are the permission fields called there?**

The Claude Managed Agents (beta) SDKs change the casing by language. Java and PHP use camelCase, while C# and Go use PascalCase:

| API name | Java, PHP | C#, Go |
| --- | --- | --- |
| `evaluated_permission` | `evaluatedPermission` | `EvaluatedPermission` |
| `reason_code` | `reasonCode` | `ReasonCode` |
| `is_error` | `isError` | `IsError` |
| `permission_policy` | `permissionPolicy` | `PermissionPolicy` |

Two single-word names are also capitalized in C# and Go. The `configs` array, which holds per-tool policy overrides, is `Configs`, and the `evaluation` object, which names the policy behind a call's outcome, is `Evaluation`. Your Go code therefore reads `EvaluatedPermission` and `Evaluation` from a tool-use event, and your colleague's Java code works with `evaluatedPermission`.